SuperBooks, a bookkeeping product for freelancers and small teams listed in the Claude marketplace, covers several areas of a small business's records. It handles bank transactions with AI categorisation, keeps invoices and customers, offers a receipt inbox and a document vault, includes a time tracker, and produces financial reports.